An education researcher studying how agent instructions are written assumes that an AI building worksheets would read the code that generates them in order to understand the output. She checks whether Anthropic's lesson-planning skill works that way.

It does not. The `k12-lesson-plan-creation` skill in the GitHub repository anthropics/k12-teacher-skills states on its Word path, in bold: "Do not open, cat, head, or grep the renderer scripts". The rule covers everything in `scripts/`, including `render_all.sh`, the script that turns `lesson.json` into Word documents. The stated reason is that the scripts' behavior is fully specified in the skill's `rendering/docx.md`. Claude runs `bash scripts/render_all.sh lesson.json "$OUTPUT_DIR"` and relies on that written description, and when the script errors, it fixes `lesson.json` and reruns it.